A language-practice app wraps its post-refusal retries in a catch-all exception handler. Any error sends it on to the next, simpler retry, and the developer finds that temporary hiccups end in full-price requests.

The app uses fallback credit, a beta Claude API feature (header `fallback-credit-2026-07-01`) in which a retry on another model that carries the refusal's credit token is billed at cache read prices. Only a 400 error is a reason to step down. In the Python SDK that error is `anthropic.BadRequestError`.

A 529 error saying that redemption is temporarily unavailable is a different case. The token is kept, and the SDK retries the request. Treating it as a rejection could push the app to the no-token retry, which gives up the credit.

The fix is to replace the broad handler with `except anthropic.BadRequestError:` around each attempt.